While reviewing a pull request for a used-camera price checker, a developer notices that the loop appends one message per marketplace lookup. A turn in which `claude-opus-5-6` queried two marketplaces produces this Messages API history, shown schematically:

```json
// Wrong
[
  {"role": "assistant", "content": [tool_use_1, tool_use_2]},
  {"role": "user", "content": [tool_result_1]},
  {"role": "user", "content": [tool_result_2]}
]
```

Here `tool_use_1` and `tool_use_2` stand for Claude's two tool requests, and the `tool_result` entries are the app's answers. Two requests in one assistant turn is parallel tool use, and answering them in separate user messages reduces it. The correct history follows the assistant turn with exactly one user message:

```json
// Correct
[
  {"role": "assistant", "content": [tool_use_1, tool_use_2]},
  {"role": "user", "content": [tool_result_1, tool_result_2]}
]
```

The change to request in review is small: build the list of results inside the loop, and append the user message once, after the loop ends.